**Fallback failure causes in the Claude API, ranked**

Fallback, which retries a refused Claude API request on another model, can still leave the caller with a refusal. Ordered by frequency, the likely causes begin with every model declining. Second comes a category that server-side fallback excludes, and third a category for which `"default"` routing has no recommended model. Fourth, the fallback model couldn't run. Least common is a request that went out without fallback. The response is where to find the cause, and a retry on another model from application code is the follow-up, provided the refusal category allows one.